Exports behaved one way last month and seem to behave differently now. Sofia, the on-call engineer, wants to know whether something changed, when it happened, and whom to ask. Her usual method is scrolling through old commits by hand.

Claude Tag handles such investigation questions from Slack. Its clone of a GitHub repository carries the full commit history, so history questions are answered from the same checkout as code questions. In a channel where an admin granted the repository, Sofia posts:

```text
@Claude in acme/data-pipeline, did the export retry behavior change recently? Find the commit that changed it, when it landed, and who wrote it.
```

She may also want the current owner of the export directory. If the repository keeps a `CODEOWNERS` file, which records who owns which paths, Claude reads from it too when answering questions about who owns a path.